**Choosing the outcome when a thinking block is invalid**

Models with preserved thinking differ in what they do by default when a returned thinking block fails the prefix check, the test that content before the block is unchanged. Claude Opus 5.6 gives a 400 error, while Claude Opus 5.5 might give that error or none. To pick the outcome on the Claude API, a request sets `thinking.block_binding.prefix_mismatch_behavior` to `"error"` or `"drop_block"`. Both that setting and the `input_transformations` array in responses are beta additions, and they come from sending the header `thinking-binding-controls-2026-08-01`.